**Continuing work while the API is overloaded**

Capacity on the API is tracked separately for each model, so an overload on the model you are using need not halt a Claude Code session. After repeated 529 overloaded errors, you can look for capacity notices on status.claude.com or on the provider status page that the message names, and you can wait a few minutes before retrying. To carry on right away, move to a different model by running `/model`.